At home, on a Free account, Tomás lets Claude look through his Google inbox. At the architecture firm where he works, on a Team plan, he finds no such option in his connector list and wonders whether the firm bought the wrong plan.

The plan is fine. Claude's Gmail connector, which lets Claude search and work with email, is available on every Claude plan: Free, Pro, Max, Ultra, Team, and Enterprise. Team and Enterprise add one condition. Gmail doesn't appear in a member's connector list until an Owner or Primary Owner enables it for the organization.

Tomás therefore needs to ask one of the firm's Owners or its Primary Owner to enable Gmail. After that, he can select it in the Connectors directory at claude.ai/customize/connectors and sign in to his Google account.